The designer at a fitness startup has finished mockups for a branded live-class screen in the company's Mac app, and the engineer, Priya, is tempted to build that screen straight away. Nobody has yet joined a Zoom meeting from the app.

On the order of work, the Zoom plugin for Claude, a partner-built plugin in Anthropic's knowledge-work-plugins repository, has one line of guidance for the Zoom Meeting SDK on macOS: "Validate default UI join path before custom UI." The default UI is the standard meeting interface, and a custom UI is one the team builds itself, such as the designer's screen. Choosing between the two is among the common questions the plugin lists for macOS.

Following the guidance, Priya first confirms that the app can join a meeting through the default UI. The custom class screen comes after that join path has been validated.